The Entra-issued v2.0 token from the AKS `client_credentials` exchange (Entra Workload Identity) has the same claim shape as a token from the managed identity path to the Claude API. `sub` and `oid` hold the managed identity's object ID, `aud` holds the client ID of the Claude API audience app registration, `tid` holds the tenant ID, and `azp` holds the managed identity's client ID, which equals `AZURE_CLIENT_ID`.

```json
{
  "iss": "https://login.microsoftonline.com/<TENANT_ID>/v2.0",
  "sub": "9f8e7d6c-1a2b-3c4d-5e6f-...",
  "aud": "<APP_ID>",
  "oid": "9f8e7d6c-1a2b-3c4d-5e6f-...",
  "tid": "<TENANT_ID>",
  "azp": "<IDENTITY_CLIENT_ID>",
  "ver": "2.0",
  "exp": 1775527120
}
```